The plugin dashboard at a telescope manufacturer suddenly shows blank descriptions, and its download button returns `400`. The company's Claude Enterprise organization uses a customer-managed encryption key.

The Plugins API signals an unavailable key with status `400` and one of two values in `error.details.error_code`: `cmek_key_disabled` or `cmek_key_network_blocked`. Archive downloads, creates, version creates, and served-version changes return them while the key is unavailable.

The blanks share the cause. Reads and lists normally still succeed, but `display_name`, `description`, `manifest_version`, `release_notes`, and `components` come back as `null`, which does not show that none was declared. Any of these requests can also return `503`.

The dashboard should check for both codes before blaming the request's input, and point its operator to the key. Restoring the key clears all of these symptoms.